Charter captains will pay for their own trip write-ups in a fishing-charter booking app, or so the plan goes. The developer runs the integration from a Claude organization whose usage Anthropic doesn't bill directly. Each attempt to charge a captain gets a 403, and the team starts asking captains to check their credit.

The captains can't fix this one. Linked billing, the beta feature of Claude Platform that charges requests to a linked customer's Claude organization, has a requirement on the app's side too: your own organization must pay Anthropic directly. If Anthropic doesn't bill your organization directly, it can't bill customers on your behalf, and the Claude API returns a `403 permission_error` with no error code.

The team needs to bill customers from an organization that does pay Anthropic directly. A customer who is ineligible for the same reason gets 403 `user_profile_not_billable` instead.